Nobody on Fatima's team at a news publisher remembers turning off the Claude API's trace export, but it is off. As engineering manager, she wants to know whether someone must have done it or whether it can happen without a person's action.

It can happen either way. The export target is a telemetry destination, an OpenTelemetry destination registered for the organization. Its state, `TelemetryDestinationState`, is either enabled or disabled, and it says whether the destination receives deliveries. A caller can set either state. The Claude API also disables an enabled destination on its own in some cases.

Fatima can settle the question by retrieving the destination:

```
GET /v1/organizations/telemetry_destinations/{destination_id}
```

The `reason` of the disabled state says whether a caller or the API disabled the destination and, when the API did, why. The OpenTelemetry export guide explains when the API disables one.